**Build plan written. How do I launch it in the riv2025 demo?**

Pass the project's name to `make`. In Anthropic's Long-Horizon Coding Agent Demo (`anthropics/riv2025-long-horizon-coding-agent-demo`, archived after AWS re:Invent 2025), either of these commands starts a custom project:

```bash
make launch PROJECT_NAME=myapp

make launch-local PROJECT_NAME=myapp
```

Here `myapp` is a placeholder. Replace it with the name of the directory you created under `prompts/`, since the agent uses `PROJECT_NAME` to find the build plan at `prompts/{PROJECT_NAME}/BUILD_PLAN.md`. Without the override, `PROJECT_NAME` keeps its default of `canopy` and the agent works from the Canopy app's plan.